**Worked example: a disk cleanup session with the Claude bash tool**

An operator asks Claude to check a server and back up a data folder. The application declares `{"type": "bash_20250124", "name": "bash"}` in a Messages API request, runs each command that Claude names and returns the text as a `tool_result`.

Suppose the session includes these commands:

1. `df -h && free -m` reports disk and memory.
2. `ps aux | grep python` shows which Python processes are running.
3. `export PATH=$PATH:/new/path && echo $PATH` extends the path.
4. `wc -l *.csv && ls -lh *.csv` sizes up the data files.
5. `find . -name "*.py" | xargs grep "pattern"` locates scripts that contain a string.
6. `tar -czf backup.tar.gz ./data` creates the backup.

None of these waits on stdin, which matters because interactive programs such as `less`, `vim` and password prompts can't run in the session.

Now consider the token cost. On `claude-opus-5-6`, one of the Claude 4.7 and later models, the bash definition contributes 325 input tokens; Claude Mythos Preview has the same figure. Switching to `claude-sonnet-4-6`, in the Claude 4.6 and earlier group, makes it 244. Either number is added to the model's tool use system prompt, which is present whenever any tool is. Every line of stdout or stderr, each error message and any large file content returned then uses more tokens, so a broad search in step 5 raises the total.

The same session can run with any model on the Claude API, Amazon Bedrock, Amazon Bedrock (bedrock-runtime), Claude Platform on AWS, Claude Models on Google Cloud (Anthropic managed or Google managed) or Microsoft Foundry.